**Overrides on `= error` and `= incomplete` in Claude Approvals**

An override on `= error` or `= incomplete` chooses another verdict for the case where a Claude Approvals classifier gives no answer. Place it above the overrides that read the answer. For a custom classifier named `change_risk`, the condition looks like this:

```yaml
"repo/change_risk = error"
```

There is one exception: an override can't choose another verdict when the missing answer is needed by the rule's own `if`. Move that comparison from the rule's `if` into an override. Claude Approvals is in public beta on Team and Enterprise plans.